**Q: I updated only the secret key on our Claude Tag AWS connector and now AWS answers `SignatureDoesNotMatch`. What did I break?**

Probably the key pair. On an **AWS SigV4** connector in Claude Tag, `SignatureDoesNotMatch` means the request that AWS received doesn't match the one signed by Agent Proxy, the layer that signs Claude's outbound AWS requests. One thing to check is that the access key ID and secret access key belong to the same IAM identity. The form is write-only, so a partial update like yours can leave the stored values mismatched.

Fix it by re-entering the access key ID, secret access key, and session token together. If the error persists, check whether a proxy or gateway of your own sits between Anthropic and AWS, which is the other cause.